The `architecture` skill is a file at `engineering/skills/architecture/SKILL.md` in Anthropic's GitHub repository anthropics/knowledge-work-plugins, and it belongs to the Engineering plugin there. Its job is to create an Architecture Decision Record (ADR) or to evaluate a system design. The skill is run as a slash command:

```
/architecture $ARGUMENTS
```

Its argument hint, which indicates what should be typed after the command, is "<decision or system to design>".